Nonprofit staff who want training on Claude that they can put to use the same day have a 45-minute, on-demand session from Anthropic designed for that purpose. It applies whether their organization is on the Team plan or the Enterprise plan, since the session covers and labels both. Its title is "Claude for Nonprofits: A Staff Guide to Making Claude Useful on Day One".